**Q: I've vetted plenty of third-party tools. Why does Legal Builder Hub make such a fuss over installing a community skill, and what are its safeguards?**

An installed community skill runs with your access to client data, matter files and your team's playbook. For that reason, Anthropic's Legal Builder Hub plugin (claude-for-legal repository) treats every install and every update as a trust decision. It stacks four layers of defense:

1. An admin-controlled allowlist.
2. Display of the skill's raw source rather than a summary.
3. Heuristic scans for prompt-injection patterns.
4. Human approval, every time.

The README is explicit that none of the four layers is sufficient on its own.